**Q: I listed two backup models in `fallbacks` on a Claude API `/v1/messages` request. I'm assuming the second one only gets a turn if the first one refuses too. Is that right?**

Yes. In the Claude API's beta Messages API, `fallbacks` is an opt-in server-side retry on substitute models that runs when the requested model declines for policy reasons, and its array entries are tried in the order you list them. The first entry's model is tried first. If it also declines, the second entry is tried, and the chain continues that way down the list.

```json
"fallbacks": [
  {"model": "<first-substitute>"},
  {"model": "<second-substitute>"}
]
```

With this array, `<second-substitute>` is reached only after both the requested model and `<first-substitute>` have declined.